A request to start Zoom AI Companion's meeting Q&A can fail either by timing out or by being declined, and the Zoom Meeting SDK for Windows tells an app which one happened with a single boolean. That flag, `bTimeout`, is true for a timeout and false for a declined request. According to the AI Companion example in the partner-built Zoom plugin, it is the argument of the event handler's `onFailedToStartQuery` callback.

```cpp
void onFailedToStartQuery(bool bTimeout) override {
    // bTimeout true: request timed out
    // bTimeout false: request declined
}
```